A file that comes close to Claude's upload limits, or passes them, can be handled by breaking it up. As an example, a PDF of 1,500 pages is beyond the 1000-page maximum, but two parts of 750 pages are each within it. For larger files in general, consider splitting them into smaller sections before uploading them to Claude.